Turning a set of documents into one corrected table breaks into three roles: extract, verify and assemble. In a Claude Managed Agents (beta) multiagent session, each role can be its own agent. Extraction goes to a fast agent (Claude Haiku 5.5 is one choice) that produces a JSON file for every input document. Verification goes to an agent that compares each JSON file with its original document. Assembly stays with the lead, which applies corrections and saves the final table in `/mnt/session/outputs/`. This pipeline uses the same lead-plus-specialists shape as an engineering team with reviewers and a test writer.